**Q: Configuring our token issuer for Linked billing. Which audience and expiry should the JWTs carry?**

For the audience, use the **Expected audience** from the Claude Console. It appears on your app's **Client authentication** tab only after you choose an identity provider, set the match rules, and click **Save**. Your identity provider must put exactly that value in the `aud` claim of each client assertion, the JWT your back end sends to `auth.claude.com` to prove that a request comes from your app.

For expiry, stay within your issuer's maximum lifetime, which is 1 hour by default, and go shorter where practical. An intercepted assertion works for whoever holds it until it expires. Linked billing is in beta, so this behavior can change.